**The reference folder of the `build-mcp-app` skill**

An MCP app is a standard MCP server that also serves UI resources, which are interactive components, called widgets, rendered inline in the chat surface. The `build-mcp-app` skill teaches how to build one. It belongs to the `mcp-server-dev` plugin in the GitHub repository anthropics/claude-plugins-official, and it keeps the material that does not fit in its main instructions in a `references/` folder holding six files:

- `iframe-sandbox.md`
- `widget-templates.md`
- `apps-sdk-messages.md`
- `payload-budgeting.md`
- `abuse-protection.md`
- `directory-checklist.md`

The first three deal with the widget itself: where it runs, what it starts from and how it communicates.

Where it runs is the subject of `references/iframe-sandbox.md`. That file covers CSP (Content Security Policy) and sandbox constraints, the bundle-inlining pattern, image handling and host theming. The skill's main instructions point to it for CSP debugging, since they name CSP violations as the number one reason widgets silently fail, showing a blank rectangle with no error in the main console.

What it starts from is found in `references/widget-templates.md`, a set of reusable HTML scaffolds for four widget types: picker, confirm, progress and display.

How it communicates is documented in `references/apps-sdk-messages.md`, which describes the API of the `App` class. Its topics are messaging between widget, host and server, together with lifecycle and supersession. The skill's main instructions use `App` members such as `getHostContext()` and `onhostcontextchanged` for following the host's theme, and `callServerTool` for calling widget-only helper tools.